**Does adding a UI break a text client?**

Attaching an MCP App, which is an interactive interface for a tool, doesn't stop an MCP server from working where only text is shown. After the quickstart's `roll_dice` tool gains its dice view, the server still connects and the tool still runs, with the rolls reported as text and no drawn dice or **Roll again** button. The client that behaves this way is Claude Code. To confirm it, check that `claude mcp list` reports the `quickstart` server as connected, and send a dice-rolling prompt through `claude -p`.